# Design Note: How MCP Core Maintainer Meeting Agendas Are Ordered

Formal reviews of SEPs, the proposals for the Model Context Protocol (MCP) specification, are held at regular Core Maintainer meetings during a release's review window. Release managers draw each agenda from the SEP review queue using three sorting rules, applied in sequence.

**First, request type.** Proposals that are ready for formal review go ahead of pre-reviews, which are feedback discussions on incomplete proposals.

**Second, roadmap alignment.** Inside each of those two groups, proposals aligned with the roadmap come first. The roadmap is what Core Maintainers publish during planning: priorities for the next six to twelve months, plus dependencies across working groups and SDKs. Alignment affects only review priority. A roadmap item can still fail to be accepted, or miss a given release.

**Third, readiness date.** When proposals share the same roadmap alignment, the oldest readiness date wins.

Because the rules are applied in order, a roadmap-aligned pre-review still follows a proposal that is ready for formal review and is not on the roadmap.

The readiness date behaves differently depending on why a proposal is still waiting:

| Situation | Readiness date |
| - | - |
| Deferred only because the agenda was full | Kept |
| Returned for substantive revision | Replaced with a new date on resubmission |

A proposal squeezed out by a crowded meeting therefore retains its seniority under the third rule, while a substantively revised one is ranked by its newer date.

Exceptions to the ordering are possible, and release managers record the reason for each one in the queue.